**Which details about a teammate does the Claude API's Get User call show?**

*I'm putting together a little internal page that shows who someone is in our organization. If I look a person up by ID, will I see their role and email, or only the name?*

Both role and email are in the example response. For Get User (`GET /v1/organizations/users/{user_id}`), the example 200 response has six fields: `id`, `added_at`, `email`, `name`, `role` and `type`. It looks like this:

```json
{
  "id": "user_01WxYzAbCdEfGhJkMnPqRsTu",
  "added_at": "2024-10-30T23:58:27.427722Z",
  "email": "user@example.com",
  "name": "Jane Doe",
  "role": "admin",
  "type": "user"
}
```

The returned value is an `OrganizationUser` object, the Claude API's record of an organization member. From this example, your page could display `name`, `email` and `role` after one request.